Ingrid contributes to an open-source Model Context Protocol (MCP) client. A user asked her to support the IDs that servers now return for carts and browsers, and she spent an afternoon searching the schema for a message type or method to implement. She found none.

There is nothing to find. Explicit state handles, the server-minted identifiers described in SEP-2567 (Final, created 2026-03-11), are not a protocol change. MCP has no `handles/*` method, no handle type in the schema and no wire-level concept of a handle. To the protocol, a handle is a string in a tool result and later a string in a tool argument, indistinguishable from any other tool data.

A result might contain this ordinary field:

```jsonc
"structuredContent": { "basket_id": "bsk_a1b2c3" }
```

The model then sends `"bsk_a1b2c3"` back as an argument in a later `tools/call`. Ingrid has no handle-specific message format to add.